**`io.modelcontextprotocol/logLevel` in MCP**

`"io.modelcontextprotocol/logLevel"` is an optional request `_meta` key in the Model Context Protocol (MCP) that sets the desired log level for one request. It replaces the former `logging/setLevel` RPC. A client opts in to log messages by explicitly setting a level; if the key is absent, the server MUST NOT send any `notifications/message` notifications for that request. The key is deprecated as of protocol version 2026-07-28 (SEP-2577) and remains in the specification for at least twelve months.

```json
{
  "_meta": {
    "io.modelcontextprotocol/protocolVersion": "2026-07-28",
    "io.modelcontextprotocol/clientCapabilities": {},
    "io.modelcontextprotocol/logLevel": "warning"
  }
}
```